An admin of a Claude Console organization on the Claude API that has no parent organization may still be unable to find the switch for the Compliance API. That combination suggests the organization might not qualify for self-service enablement, so the account team or Anthropic support is the next contact. The symptoms are a missing **Compliance API** section or a page-not-found error on the **Compliance** page, and role and parent status should be verified before reaching out.